Local session, remote session or chat: for one product, any of the three is possible in the Compliance API. A Claude Enterprise reviewer looking for a particular conversation from that product cannot assume it sits with the sessions on users' machines, because it might instead be returned among cloud sessions or exist as a chat. The product with this three-way split is Claude in Chrome, and its session coverage is in beta.